Two IDs arrived in a handover note for an insurance-quote explainer, one starting with `agent_` and one with `env_`. The developer taking over wants to start a conversation with the agent and isn't sure where each value goes.

Both are inputs to `ant beta:sessions create`, the `ant` CLI command that starts a Claude Managed Agents session. The agent ID goes in `--agent`, the environment ID goes in `--environment-id`, and `--title` gives the session a title.

```bash
ant beta:sessions create \
  --agent agent_011CYm1BLqPXpQRk5khsSXrs \
  --environment-id env_01595EKxaaTTGwwY3kyXdtbs \
  --title "Quote walkthrough"
```

The JSON output includes a third identifier, the session `id`, such as `session_01JZCh78XvmxJjiXVy3oSi7K`, alongside a `status` such as `"running"`. That session `id` is the value that `ant beta:sessions:events send`, `list` and `stream` take as `--session-id`.